Validating an organization's external key is a separate operation from reading or updating it. The request is a POST to the key's path with `/validate` appended, that is /v1/organizations/external_keys/{external_key_id}/validate. With the Anthropic Python SDK, the outcome comes back typed as `ExternalKeyValidateResponse`. You trigger it by passing the key's ID to the `validate` method of `client.organization.external_keys`, where `client` is the SDK client.

```python
check = client.organization.external_keys.validate(
    external_key_id
)  # ExternalKeyValidateResponse
```